A help-desk lead at a design agency has pointed the staff's Claude Desktop installs at the company's Claude apps gateway, yet the request to `/user/bootstrap`, the endpoint that hands Claude Desktop its configuration, comes back as a 404.

Two requirements apply. The gateway server needs Claude Code v2.1.203 or later, and the endpoint is opt-in: it answers 404 unless the policy that matches the user contains a `desktop` key. The key needs no settings inside it, because an empty `desktop: {}` is enough. To let in everyone at once, the lead puts the key on the `match: {}` base layer, which opts in every policy that inherits from it:

```yaml
managed:
  policies:
    - match: {}
      desktop: {}
```

The gateway reads `gateway.yaml` only at startup, so the change takes effect after a restart.